**Why a TypeScript MCP server keeps the `audience` check in `jwtVerify`**

Comparing a token's audience with your Model Context Protocol (MCP) server is the job of `audience` in `jwtVerify`, so don't remove it. A second check in the MCP TypeScript SDK sees only what the verifier reports and rejects a mismatched or missing resource. That check is the `expectedResource` option of `requireBearerAuth`, and versions of `@modelcontextprotocol/express` before 2.0.2 ignore it. In the verifier, the token check comes first and the reported resource follows from it:

```typescript
const { payload } = await jwtVerify(token, jwks, {
  algorithms: ["RS256"],
  issuer: ISSUER,
  audience: MCP_SERVER_URL.href,
  requiredClaims: ["exp"],
  clockTolerance: 30,
});
// the returned AuthInfo then includes: resource: MCP_SERVER_URL
```